**Where is (0, 0) once Claude has padded my image?**

*First vision project here. If extra pixels get added, I'm worried the corner moves and I need some fancy transform.*

The origin stays at the top-left corner of your image, with x increasing to the right and y increasing downward. Claude adds padding only along the bottom and right edges, so nothing is inserted between the origin and your content.

That keeps the mapping simple. To get back to the original image, scale each axis linearly: divide x by the resized width and multiply by the original width, then do the same for y with the heights. No offset is involved. Use the resized dimensions, meaning the size the image was scaled to before padding, and not the padded ones.